# Diagnosing the "Connect" button in the Claude Office add-ins' Connectors menu

In Claude for Excel, PowerPoint, Word, and Outlook on a third-party platform, each connector is a remote MCP server defined in the `mcp_servers` key or in the Enterprise Admin Console. Work through these checks when the "Connect" button or a server's silence is unexpected.

**Check 1: the server has received no requests.** For an `mcp_servers` entry whose `discover` field (the OAuth sign-in setting) is `true`, this is normal until the user selects "Connect". Once the user signs in, requests include `Authorization: Bearer` with that user's token plus any configured `headers`, and the add-in reconnects at each load while it has the token.

**Check 2: an unauthenticated server offers a sign-in that never completes.** Such an entry has no `headers`, so leaving out `discover` produces a sign-in offer. State the value:

```json
{ "url": "https://docs.example.com/mcp", "label": "Public docs", "discover": false }
```

**Check 3: the button remains after `discover` was changed.** A running add-in can go on displaying the old button until it reloads. Have users restart Excel, PowerPoint, Word, or Outlook; in Office on the web, a page reload does it.

**Check 4: the server comes from the Enterprise Admin Console.** There is no `discover` field to edit for these servers. Without headers, a sign-in is always offered. With headers and no OAuth setting, the add-in connects right when it loads.